**How many tokens are involved when a nightly batch job reaches the Claude API through Okta, and who issues each one?**

Two. With Workload Identity Federation (WIF), Okta acts as the identity provider and issues the first token: an OIDC access token, in the form of a signed JSON Web Token (JWT), granted to an Okta service application through the OAuth 2.0 `client_credentials` grant. To obtain it, the job authenticates to Okta, typically with `private_key_jwt`, which means that no shared secret is stored.

Anthropic issues the second token. The job presents the Okta JWT to Anthropic and receives a short-lived access token in exchange. Whichever Okta authentication mechanism you pick should follow your company's guidance and security practices.